**How to Format a Trade Study Memo and Its Table in Claude for Manufacturing**

These steps follow the instructions that the trade-study-report skill in the Claude for Manufacturing plugin gives Claude.

1. **Find the plant's trade study template.** The template is a controlled document, and the decision memo follows it. When no template is on file, use a plain neutral format and name the missing template.
2. **Keep the house artifact style off the memo.** A separate internal comparison view may use that style. The memo itself never does.
3. **Lay out the comparison table.** Put options in rows and criteria in columns. Fill each cell with the raw score, the normalized score and, for the winning combination of weights, the contribution to the total. Rank the options by weighted total.
4. **Cite every score.** Each score's source is given as the skill's `matrix-and-scoring.md` reference directs.
5. **Count the scores by basis in the header.** The basis of a score is analysis, estimate or judgment, and the header tallies each, as in "14 analysis, 5 estimate, 6 judgment."
6. **Open the memo with the recommendation.** State the chosen option plainly in the first line. Ground the reasoning that follows in the scored comparison instead of rebuilding the case from scratch.
7. **List what is still unresolved for the winner.** The skill's examples are an untested load case, a supplier not yet qualified for the material, and a tolerance close to demonstrated capability. Name such items even when none of them alters the recommendation.